**Plugin security scanning**, also labeled **Skill and plugin security scanning**, is a setting in the **Policy** tab or page of **Organization settings**. While an Enterprise organization keeps it turned on, Anthropic scans MCP skills from custom connectors. A skill version then loads in Claude Code only after its scan finishes, and a version that fails is blocked. In some organizations, including those with zero data retention or customer-managed encryption keys, connector skills load without a scan after an Owner turns on **Skills over MCP**.